**Collecting staggered reports from async helpers**

Helpers that sleep for 1, 2 and 3 seconds send their reports at different moments, so a single wait does not gather all of them. In the sample output of the Claude Cookbook's async subagents recipe (June 2026, Python SDK and asyncio, configured for `claude-opus-4-8`), the lead received "done, slept 1s" from helper1, then "done, slept 2s" from helper2, then "done, slept 3s" from helper3, in three separate waits. Every wait ended with the result `woke: new messages`, and each was a call to `wait_for_message({})`.